**Reviewing a PR that adds an MCP server mid-conversation. What should live in `mcp_servers`, and what in the system message?**

Check for a clean split. In this Claude Messages API beta (headers `inline-tools-2026-09-15` and one `mcp-client` header), everything needed to connect, namely `type`, `url`, `name` and `authorization_token`, belongs in the request's `mcp_servers` list, as with any MCP connector request. The appended `role: "system"` message holds a `tool_addition` block, which offers tools from that point onward and identifies the server only by `mcp_server_name`:

```json
{"type": "mcp_toolset", "mcp_server_name": "calendar"}
```

Flag the PR if a URL or token shows up inside the `tool_addition` block, which never holds either. Requests made this way still use the MCP connector, so its data retention terms apply.